**If I keep refreshing a conversation summary in the background, won't my Claude API bill balloon?**

Repeated background updates do cost tokens, and the Claude Cookbook's "Session memory compaction" recipe (January 2026) tackles that cost with prompt caching. It applies caching to the background calls that update session memory, the running summary used when the conversation is compacted, and says this cuts the cost of those updates by roughly 80%. That figure refers to the background memory updates specifically. Caching depends on the message prefix structure staying identical between requests, so build those update calls with a consistent message format.